**Nightly job: Claude draws a matplotlib chart, and I need it on disk. What's the end-to-end Python?**

Files that the model saves to its output directory are reported by ID in the code execution tool result. Look for `bash_code_execution_tool_result` blocks whose `content.type` is `bash_code_execution_result`, take each `file_id` from the inner `content` list, and download through the Files API. With the Python SDK for the Claude API:

```python
import anthropic

client = anthropic.Anthropic()

response = client.messages.create(
    model="claude-opus-5-6",
    max_tokens=4096,
    messages=[
        {
            "role": "user",
            "content": "Create a matplotlib visualization and save it as output.png",
        }
    ],
    tools=[{"type": "code_execution_20250825", "name": "code_execution"}],
)

for item in response.content:
    if item.type == "bash_code_execution_tool_result":
        if item.content.type == "bash_code_execution_result":
            for output_block in item.content.content:
                file_id = output_block.file_id
                metadata = client.files.retrieve_metadata(file_id)
                client.files.download(file_id).write_to_file(metadata.filename)
```

Only files at the top level of `$OUTPUT_DIR` are captured; anything written elsewhere stays in the container. Since your job depends on the chart, prompt the model to copy it there and list the directory in the same command.